The browser use tool (`browser_toolset_20260801`), which lets Claude navigate, read, and interact with webpages in a browser that your application runs, isn't currently available in Claude Managed Agents. It is used through the Messages API, where a request lists the toolset in its `tools` array and your application runs the calls that Claude returns.